**A plugin scan comparison that stops matching with no error**

Java code that compares a plugin's scan reason with a hyphenated string such as `credential-exposure` no longer matches after Anthropic Java SDK 3.22.0, and nothing is thrown to signal it. The value is now spelled `credential_exposure`, because the release of 2026-12-14 switched these values from kebab-case to snake_case and turned the field into an enum. The affected field is `content_scan.reason`.